**Q: What do I click to get the monthly API credits that come with my Claude plan?**

Work on claude.ai in a web browser:

1. As a Max or Ultra subscriber, open **Settings > Billing** (claude.ai/settings/billing). As a Team Owner or Primary Owner, open **Organization settings > Billing** (claude.ai/admin-settings/billing).
2. Find the **API credits** section and select "Link organization."
3. Choose the Claude Console organization that should receive the credits, or create a new one.
4. Review the Supplemental Credit Terms, then link the organization.

The credits then appear in that organization's balance, ready to use. You need the Owner, Admin, or Billing role in the Console organization, and you can't change the linked organization yourself afterward.